Wedding planner Aisha has a new client and wants one place in Claude Cowork for that event's vendor lists and her house rules on tone, instead of pasting them into each task.

She needs a project, a dedicated workspace that groups related tasks with its own files, context, instructions, and memory. To create one, she finds Projects in the left navigation panel and clicks the "+" button, or "New" if she sees that instead. Three ways to create a project appear:

- "Start from scratch" sets up a new folder with instructions and files.
- "Import from project" builds on an existing Claude chat project.
- "Use an existing folder" takes a folder on her computer as context.

Since this client has no earlier chat project or folder, "Start from scratch" suits Aisha. Projects in Cowork require the latest version of Claude Desktop.